How do you keep a sales-support agent working on sales data and away from engineering's files? A business systems lead at an equipment distributor asks this as her company deploys autonomous AI tools to several departments. Cyera's Claude Marketplace listing answers with a capability called "Govern with High-Precision Data Context." It describes anchoring Cyera Agent Guardian, Cyera's control layer for Claude environments, in the data itself. The method relies on classification, which the listing calls "industry-leading"; that description is Cyera's own. The stated goal is that autonomous systems operate strictly within their authorized business boundaries. For the systems lead, the idea Cyera puts forward is that governance starts from classifying the data, and each department's agents are then kept to the boundaries they have been authorized for.